A reviewer at a commercial or Medicare Advantage plan should know that the plan's own payer-specific policies may differ from the ones used in an AI-drafted assessment and are not applied. The policies checked are Medicare LCDs/NCDs, which come in through the CMS Coverage MCP Connector. Anthropic lists this under "COVERAGE POLICY LIMITATIONS" in the disclaimers for the Prior Authorization Review Skill of its Claude for Healthcare plugin.